**Six operations for vaults, seven for credentials**

Six operations apply to vaults in the Claude API, and seven apply to the credentials that vaults contain. Both resources can be created, listed, retrieved, updated, deleted and archived. The seventh credential operation validates an MCP OAuth credential through `POST /v1/vaults/{vault_id}/credentials/{credential_id}/mcp_oauth_validate`, and vaults have no counterpart to it. All thirteen endpoints belong to the Vaults API, which is in beta.